**Intent and context in `auto` evaluation**

A permission policy in Claude Managed Agents (beta) controls when an enabled tool runs. Under the `auto` policy, the server examines each call before it runs and then allows it, denies it, or asks you. It weighs context such as which tool is being called, the call's input, the calls the agent made earlier, and your intent, which means what you have asked for. Because this context varies, one `bash` call can pass while the next does not. A call determined to be safe is allowed just as it would be under `always_allow`. A call on which the server reaches no determination waits for approval, as under `always_ask`.

Intent comes from what you post in `user.message` events, and it can lead the server to allow a call it would otherwise have denied. If your application forwards untrusted end-user text in those events, that text counts as your intent too. Any tool that you would not let that end user run without review therefore belongs on `always_ask`.

Four kinds of content do not count as intent: a tool result, a fetched webpage, an MCP server's response, and a message between session threads. They are still part of the session. The server can read them, and what they say can influence a later decision. One route deserves attention. When a `user.message` attaches a condition to a call, such as "remove the build folder once the tests pass," a tool result can serve as evidence that the condition holds. A false result can lead the server to allow the call.

Intent also has a limit. The server evaluates some calls as high-risk no matter who asks, so a request in a `user.message` cannot unlock every call.